A media engineer copied his working sound handler to process camera frames from Zoom calls, keeping the same three arguments. The participant's name is no longer where he expects it.

The argument lists differ in the `@zoom/rtms` SDK, which receives Zoom RTMS media. In the SDK Quickstart of the partner-built Zoom plugin (anthropics/knowledge-work-plugins repository), `client.onAudioData` and `client.onShareData` (screen share) take `(buffer, timestamp, metadata)`. `client.onVideoData` has an extra `trackId` in third position, so `metadata` comes fourth: `(buffer, timestamp, trackId, metadata)`. The video buffer holds H.264 NAL units or JPG/PNG frames. He adds the missing argument:

```javascript
client.onAudioData((buffer, timestamp, metadata) => {
  console.log(`Audio from ${metadata.userName}: ${buffer.length} bytes`);
});

client.onVideoData((buffer, timestamp, trackId, metadata) => {
  console.log(`Video from ${metadata.userName}: ${buffer.length} bytes`);
});

client.onShareData((buffer, timestamp, metadata) => {
  console.log(`Screen share from ${metadata.userName}: ${buffer.length} bytes`);
});
```